**Setting one permission policy for a whole toolset feels too blunt. Is there per-tool control in Claude Managed Agents?**

Yes. In Claude Managed Agents (beta), a permission policy controls when an enabled tool's calls can run. A toolset entry in the agent's `tools` configuration sets the toolset-wide policy in `default_config.permission_policy`, and its `configs` array overrides that default for individual tools. Every item in `configs` carries a tool's `name` and that tool's own `permission_policy`, such as `{"name": "bash", "permission_policy": {"type": "always_ask"}}`.

The mechanism works on both the agent toolset (`agent_toolset_20260401`) and MCP toolsets (`mcp_toolset`). For an MCP toolset, `name` has to be the tool name that the MCP server reports. In the C# and Go SDKs, the fields are spelled `Configs` and `Name`.